A pathologist is drafting a grant application. She needs a clear diagram of her proposed mechanism, and she is also curious about AI help with tissue-image research.

Both interests fall under one heading in the bio-research plugin, which Anthropic publishes in the GitHub repository anthropics/knowledge-work-plugins. When its `start` skill has Claude check the MCP servers (the plugin's data sources and tools), it uses a group named "Visualization & AI" with two entries. The first, `~~scientific illustration`, is for creating scientific figures and diagrams. The second, `~~AI research platform`, offers AI for biology, specifically histopathology and drug discovery. The `~~` prefix marks each name as a placeholder for a tool. Since the skill tells Claude to report which servers are connected and which are not yet set up, running it shows her whether either one is ready to use.